Clinical notes often name conditions that are being ruled out, monitored for, anticipated, stated conditionally or covered by prophylaxis, and these are coded `hypothetical`. Notes also mention past or resolved problems, marked by "s/p", "prior" or "history of", which are coded `historical`. If nothing in the wording shifts the finding, it stays `current` by default. The field that holds these values is `temporality`, one of the three assertion axes in Anthropic's clinical-note-extract skill, found in the healthcare plugin of the anthropics/healthcare repository.